**Connection dropped by your own client during a long think**

A client that waits for visible text may give up on a healthy stream from Claude Opus 5.6 or Claude Sonnet 5.6. With these models, the Claude Messages API holds back any summary of a `thinking` block until that block's thinking has finished, and some blocks may receive no summary. The fix is to widen what the timeout logic counts as activity. Until the thinking ends, the signal to count is the empty `thinking_delta` event.